So that every skill in Anthropic's Privacy Counsel Plugin works from the same understanding of a privacy team, the plugin keeps that team's setup in one file, `~/.claude/plugins/config/claude-for-legal/privacy-legal/CLAUDE.md`. A team whose details change has two ways to update it: open the file and edit it by hand, or rebuild it with `/privacy-legal:cold-start-interview --redo`. The file is produced by the cold-start-interview skill of privacy-legal, in the claude-for-legal GitHub repository, from a template titled "Privacy & Data Protection Practice Profile".